# Decision guide: allowing, restricting, or disabling Claude Code Remote Control

Remote Control connects claude.ai/code and the Claude mobile app to a Claude Code session running on a local machine. Work through these questions to find the control that fits.

**Is it available to the organization?** With Zero Data Retention enabled, an organization can't enable Remote Control. An organization that has the HIPAA configuration applied needs the unified HIPAA configuration first.

**Do you want it switched off?** Use the `disableRemoteControl` setting.

**Do you want it limited to verified devices?** Choose Trusted Devices, which blocks viewing or steering Remote Control sessions from claude.ai, the Claude mobile apps, or Claude Desktop until the device is verified. It starts off, and the plan determines who turns it on:

| Plan | Who enables it | Where | Who is covered |
| --- | --- | --- | --- |
| Team, Enterprise | An Owner | **Require trusted devices** toggle at **Organization settings > Capabilities > Remote sessions** (claude.ai/admin-settings/capabilities) | Every member |
| Pro, Max, Ultra | You | **Require trusted devices** in your settings, on the Cowork or Account page | You alone |

**Are you hoping to gate chat or the API as well?** Trusted Devices is the wrong tool for that. Its scope is Remote Control in Claude Code and Computer access in Cowork, and it leaves regular Claude chat, Claude Code in the terminal, and API usage unaffected.

**Are members mid-session?** An Owner should tell them before flipping the toggle. New sessions will need an enrolled browser, phone, or desktop app. Sessions that were already running lack full protection and can disconnect from Remote Control, and members shown `Trusted devices now required` start a new Remote Control session.